An engineer finds a Claude API key in a test script and cannot recall which organization it is tied to. One call made with that key settles the question, because on February 10, 2025, all API responses gained a header carrying the organization ID associated with the key used in the request. The header to read is `anthropic-organization-id`.